# True or false: a quiz on the Claude API wait tool

The wait tool (`"type": "wait_20261101"`, named `wait`) lets Claude pause for slow custom tool calls when an application uses async tools on a model that supports them. A running result is a `tool_result` with `"status": "running"`, and a late result is one sent afterward for the same call.

**1. After the last async job ends, requests can omit the wait tool.**
False. The entry is required whenever `messages` contain a running or late result. It belongs in the first request and every later one that sends `tools`, because introducing it later affects prompt caching and preserved thinking.

**2. A custom tool named `wait` can stand in for it.**
False. It doesn't count, the two can't share `tools`, and the custom tool needs another name.

**3. Claude may call `wait` with nothing running.**
True. Once the tool is declared, the call can appear in any response. If the answering message has no late result and leaves no call running, Anthropic recommends `No call is running.` The API doesn't check the wording.

**4. Forced tool use never selects `wait`.**
False. Where forced tool use is allowed, `tool_choice` `any` can pick it and `tool_choice` `tool` can name it.

**5. The API times out the following call after two minutes.**

```json
{ "type": "tool_use", "id": "toolu_02", "name": "wait", "input": { "timeout_seconds": 120 } }
```

False. The block arrives with `stop_reason` `tool_use`. The optional `timeout_seconds` is Claude's limit for this single wait, and the API takes no action on it.

**6. An unheld wait can be answered `No news. The wait ended after 0 seconds.`**
True, when the message has no late result and a call stays running. The number is the whole seconds held.

**7. Text that Claude writes before `wait` always arrives as a `text` block.**
False. It doesn't always.